Participants in an outpatient trial will take their tablets at home, out of sight of the study team. The lead coordinator wants the protocol to say how anyone will know the tablets were actually taken.

That content goes in Section 6.4, "Study Intervention Compliance," of the NIH-FDA Phase 2 and 3 IND/IDE protocol template provided with the clinical-trial-protocol skill in Anthropic's anthropics/healthcare repository. The protocol defines how adherence, such as administration of the study intervention or use of a device, will be assessed and, if applicable, verified. The template's examples of verification are plasma assays, electronic monitoring devices and daily diaries. The coordinator also has to discuss which documents are mandatory to complete, a participant drug log being one example, and which source documents or records will be used to calculate study intervention compliance.